Marta leads developer tooling and hears mixed stories: some engineers say they keep nearly every file change Claude Code suggests, while others say they turn many down. She wants counts instead of anecdotes.

The Claude API's beta List User Activity endpoint (`GET /v1/organizations/analytics/users`) supplies them for organizations on a Claude Enterprise plan, using an API key with the `read:analytics` scope. In each row, `claude_code_metrics.tool_actions` reports counts for the Claude Code file modification tools: `edit_tool`, `multi_edit_tool`, `notebook_edit_tool` and `write_tool`. Each of the four has `accepted_count`, the number of tool proposals accepted, and `rejected_count`, the number rejected.

```json
"tool_actions": {
  "edit_tool": {"accepted_count": 18, "rejected_count": 2},
  "multi_edit_tool": {"accepted_count": 5, "rejected_count": 1},
  "notebook_edit_tool": {"accepted_count": 0, "rejected_count": 0},
  "write_tool": {"accepted_count": 7, "rejected_count": 3}
}
```

Marta can divide accepted proposals by the sum of both counts to get a rate per tool.